**Which header for compaction with preserved thinking?**

Send the beta header `compact-2026-09-04`. It's required for this beta feature, in which the API summarizes older messages and thinking in the turns kept afterward can remain valid. A compaction request in Anthropic's Python SDK on Claude Fable 5.1 looks like this, where `history` is your message list:

```python
summary = client.beta.messages.create(
    model="claude-fable-5-1",
    max_tokens=16000,
    betas=["compact-2026-09-04"],
    messages=history[:2],
    compaction={"type": "summarize"},
)
```

A second header matters only if you also set `thinking.block_binding.prefix_mismatch_behavior`, which chooses between an error and dropping the block when kept thinking fails validation. That setting needs `thinking-binding-controls-2026-08-01` in addition to `compact-2026-09-04`.